**Where do the rubric, the test prompts and the results live in the Eval-Driven Agent Development workshop code?**

Each has its own place in the `eval-driven-agent-development` directory of Anthropic's `cwc-workshops` repository. The rubric is `src/graders.ts`, which holds declarative grader definitions. The test set is `tasks.json`, containing the 5 task prompts. Tying those together is `src/eval-runner.ts`, the harness, which runs every grader on every task. Outputs land in `runs/`, organized per task. To read what the slide decks are judged on, open `src/graders.ts`; to read what the slide-generating agent is asked to make, open `tasks.json`.